# The compose-outreach Skill in the Common Room Plugin

Anthropic's knowledge-work-plugins repository on GitHub includes a partner-built plugin for Common Room, which connects Claude to Common Room's MCP server. One of the plugin's skills, compose-outreach, writes personalized outreach messages from Common Room signal data and, when the seller wants to send, enrolls the contact in a sequence. Requests that activate it include "draft outreach to [person]", "write an email to [name]", "compose a message for [contact]", "enroll [person] in [sequence]", "send this" and "add them to a sequence".

The work proceeds in seven steps:

1. Look up the target.
2. Search the web for external hooks, if Common Room's signals are thin.
3. Read Spark, if it is available.
4. Identify the best hooks.
5. Generate all three message formats.
6. Annotate the choices.
7. Enroll, only when the seller wants to send.

Some steps draw on what the skill calls company context: what the user's company sells and who it sells to, its ICP. Claude is told to load this only when a step involves fit, ICP or positioning, and to leave it unloaded for plain lookups. The first place to look is `Me.company`, which holds the company's name, domains and a summary. Should that be empty, Claude looks the company up as an Organization, then searches the web, and if neither helps, asks the user once per session.

Step six sits between drafting and sending. Beneath the drafts Claude adds two to four sentences of signal notes explaining which signals were used and why, what was assumed, and which other angles were possible. It then asks, "Want me to enroll [Name] in a sequence with this angle?" Enrollment waits for the seller to ask to send or enroll; the skill's wording is "Never enroll unasked."